When a subagent system prompt is too big to fit on the command line, Claude Code can read it from a file using `--append-subagent-system-prompt-file`. When the goal is to trim skills, it helps to know which loaded ones are never used and how much context they take up, and the `/skill-doctor` command reports both. Claude Code gained the flag and the command in release 2.1.261.